**What does Lex's founder think AI changed about getting your writing edited?**

Nathan Baschez, who founded the AI-powered writing platform Lex, frames the change as one of access. In Anthropic's case study on Lex's use of Claude, he says: "Before AI, very few people had access to a good editor. Now, anyone can have instant access to high-quality writing assistance." The claim is his own, and it contrasts a past in which good editing reached few writers with a present in which help is open to anyone and available instantly. The case study places the remark beside its account of Lex users reporting more confidence and productivity.